Breaking spend down by the tags on chats and sessions takes one step in the request and one in the code that parses the response. In the response, the value sits in `claude_apps` under the tag key's stored spelling. In the request to the Usage and Cost Analytics API on Claude Platform (beta, header `analytics-usage-cost-2026-08-24`), the grouping is:

```
tags.claude_apps[<key>]
```

When no row at all has a value, either step may be wrong, or the tag may not be allowed on chats and sessions.